Porting a weather-bulletin writer from one streaming style to the other, a developer swaps the method name, leaves the loop as it was, and wonders whether the surrounding Python has to change too.

It does, because the two streaming calls in the Anthropic Python SDK are written differently. The recommended helper, `client.messages.stream(...)`, is opened as a context manager, meaning a `with` block, and is read inside it:

```python
with client.messages.stream(
    model="claude-opus-5-6",
    max_tokens=64000,
    messages=[{"role": "user", "content": "Write tonight's bulletin"}]
) as stream:
    for text in stream.text_stream:
        print(text, end="", flush=True)
```

The low-level form goes straight into a `for` statement, and each event reports its kind in `event.type`:

```python
for event in client.messages.create(
    model="claude-opus-5-6",
    max_tokens=64000,
    messages=[{"role": "user", "content": "Write tonight's bulletin"}],
    stream=True,
):
    print(event.type)
```

The second form uses less memory but accumulates no final message for the caller.